**Stage 6: Maintain, the stage that starts itself**

The AI-native SDLC playbook from Claude Academy describes a software lifecycle in stages, and every stage before the sixth needs a person to start it. Stage 6: Maintain is different. Claude runs headless and autonomously there, and its output closes the loop back to planning.

Traditional maintenance is reactive, because each ticket or incident waits for a person to act. An alert at 3 a.m. can be missed, a ticket can sit in the backlog, and post-mortem actions may never reach the codebase if another fire starts first. In AI-native maintenance, a trigger invokes Claude with no person in the path. The trigger can be a control-band breach (a metric leaving the range around its normal level), a ticket, a channel message or a schedule. Claude diagnoses the problem, acts only through gated routes, and records what it finds as intent.md.

That file uses the Stage 1: Plan format that a person would use. It covers the anomaly and its evidence, a proposed outcome, the affected systems and any open questions, and it then moves through the pipeline like any other work. Between stages sits an independent confidence gate, either a deterministic check or an adversarial reviewing agent, which decides whether the previous stage's output continues or is escalated to a human.

People triage and review the work rather than starting it. The service owner or on-call engineer marks each finding as fix now, schedule or dismiss, and routes product-facing findings to the product owner. Dismissals tune the bands and help reduce noise. Once a fix ships, the team adds an eval for the incident so that such issues are guarded against going forward.